# How to create a scheduled Managed Agents deployment with the Python SDK

A scheduled deployment makes Claude Managed Agents (beta) start sessions on a cron schedule. These steps assume an existing `client`, `agent` and `environment`.

**1. Call `client.beta.deployments.create`.**

```python
deployment = client.beta.deployments.create(
    name="Weekly compliance scan",
    agent=agent.id,
    environment_id=environment.id,
    async_tools={"type": "enabled"},
    initial_events=[
        {
            "type": "user.message",
            "content": [{"type": "text", "text": "Run the weekly compliance scan."}],
        },
    ],
    schedule={
        "type": "cron",
        "expression": "0 20 * * 5",
        "timezone": "America/New_York",
    },
)
```

**2. Pass both required references.** The call needs `agent` and `environment_id`. Supply them in the same form that `sessions.create` accepts.

**3. Leave the beta header to the SDK.** Deployments need `managed-agents-2026-04-01`, and the SDK adds it to every call under `client.beta.deployments.*` and `client.beta.deployment_runs.*`. That is why the code above sets no header.

**4. Turn on async tools.** New deployments should set `async_tools={"type": "enabled"}`. The session created for each run then has async tools. These change how a client answers calls, so review any client code that responds to them.

**5. Verify the schedule in the response.** The call returns a deployment object whose ID begins with `depl_`. Among its fields are `status` (for example `"active"`), `paused_reason` and `schedule`. Inside `schedule` are `last_run_at` and `upcoming_runs_at`, the list of next fire times. Compare those timestamps with the times you had in mind. For the Friday evening expression above, an entry such as `2026-05-09T00:00:00Z` is Friday, May 8 at 8:00 PM in New York, which confirms that the expression parsed as intended.